Teams using Slack or Teams for chat, Notion or Confluence as a knowledge base, PagerDuty or Opsgenie for incident management, Datadog or New Relic for monitoring, Linear, Jira or Asana as a project tracker, and GitHub or GitLab for source control can connect them over MCP. Those products are only examples of six categories, and a file named CONNECTORS.md holds the full list of what is supported. The categories are those of the engineering plugin in Anthropic's `anthropics/knowledge-work-plugins` repository.